**Is it safe to tweak a tool's schema between turns?**

Not by rewriting the original declaration. On the Claude API, doing so throws away the conversation's cached prompt prefix and invalidates the thinking blocks that earlier responses contained, and returning those blocks in the next request can bring a 400 error. Both effects come from altering an entry in `tools[]`. The alternatives are a `tool_addition` block carrying a `tool_definition`, under beta header `inline-tools-2026-09-15`, or saving the change for a new conversation.